Although 1.x of the `anthropic` Python SDK is a small step from the last 0.x release, it removed long-deprecated surface, and one whole API went with it. Code that still depends on that API can be located with four literal searches:

```
rg -n -F completions.create
rg -n -F HUMAN_PROMPT
rg -n -F AI_PROMPT
rg -n -F max_tokens_to_sample
```

A match that belongs to an Anthropic SDK call shows a remaining use of the removed Text Completions API.